**My cost spreadsheet hardcodes prompt caching reads at a tenth of the input price for every Claude model. Is that still accurate?**

No single percentage covers all Claude models, so make the rate a per-model value. As a share of each model's base input price, a cache read costs:

- **2.5%** on Claude Fable 5.2, Claude Mythos 5.2, Claude Fable 5.1 and Claude Mythos 5.1
- **5%** on Claude Opus 5.6, Claude Opus 5.5, Claude Sonnet 5.6 and Claude Sonnet 5.5
- **10%** on other models, such as Claude Opus 4.5

Your formula is right for Claude Opus 4.5, where 10% of $5 gives $0.50 per million tokens. For Claude Opus 5.6, 5% of $4 gives $0.20, and your sheet would show twice that.